**`evaluated_permission` set to `ask` on a custom tool call**

An `agent.custom_tool_use` event in Claude Managed Agents (beta) carries an `evaluated_permission` value, and `ask` means the call needs your confirmation. Custom tools, which run in your own system, use the same `user.tool_confirmation` event as other tool calls. After allowing the call, run the tool yourself and send a `user.custom_tool_result`. In this Python code, `call_tool` is your own function:

```python
client.beta.sessions.events.send(
    session.id,
    events=[{"type": "user.tool_confirmation", "tool_use_id": event.id, "result": "allow"}],
)
client.beta.sessions.events.send(
    session.id,
    events=[
        {
            "type": "user.custom_tool_result",
            "custom_tool_use_id": event.id,
            "content": [{"type": "text", "text": call_tool(event.name, event.input)}],
        },
    ],
)
```